**Recognizing an `fdis_` ID**

`fdis_01SDCCSbTxrXDpWc1phhtcfK` is the sample tagged ID, starting with `fdis_`, that Anthropic's example gives to a newly registered OIDC issuer for workload identity federation. It appears as the `id` field of an object that identifies itself with `"type": "federation_issuer"`. The Claude API sends such an object, with HTTP status 200, when a `POST /v1/organizations/federation_issuers` request succeeds; the name of that method is Create Federation Issuer.